Before launching an agent that catalogs a donated book collection, a public library's developer asks what happens with the settings she never filled in. Her fast model consults a stronger one, and she supplied only the required fields:

```json
{"type": "advisor_20260301", "name": "advisor", "model": "claude-opus-5-6"}
```

That is a complete definition of the advisor tool, a Messages API beta (header `advisor-tool-2026-03-01`) through which an executor model gets guidance from an advisor model. Its three optional parameters fall back to these defaults:

- `max_uses` is unlimited, so the number of advisor calls has no cap.
- `max_tokens` is the advisor model's own output cap.
- `caching` is `null`, so the advisor's transcript gets no prompt caching.

Advisor calls are billed at the advisor model's rates, so she may want explicit values before a long run. These are Messages API settings; Managed Agents has no `max_uses` or `max_tokens` option for its advisor.